An audit trail of setting changes, with the person and the time, comes from the Activity Feed in Anthropic's Compliance API, although only most of the settings, and not necessarily all, produce events there. Current results for the security controls that Anthropic recommends come from Security posture in the Compliance API. When you need just the values enforced at read time, with no snapshot taken, call Get effective organization settings (`GET /v1/compliance/organizations/{org_uuid}/settings`).